The approach paragraph in an eval hill-climbing plan says briefly how the loop will improve a Claude-powered app against a fixed eval. In one example, every round begins with a fresh analyzer reading the train traces, meaning the transcripts of cases in the training split, and proposing one change. That change is applied, the full eval set is rerun, and a status table is posted. The example also sets a ceiling on rounds: 8 rounds max.